While reviewing her branch list, a game developer named Sofia notices that two lines start with a plus sign. Both branches were deleted on the remote, and she wonders whether she can delete them locally like the others.

The `clean_gone` command in the commit-commands plugin, published in anthropics/claude-plugins-official, explains the marker. In the output of this command:

```bash
git branch -v
```

a branch with a '+' prefix has an associated worktree, and according to `clean_gone`, that worktree must be removed before the branch is deleted. Sofia's two branches therefore need their worktrees taken away first. The command's script follows the same order for every branch marked [gone] (deleted on the remote, still present locally): it deals with the worktree first and deletes the branch afterwards.